**Clearing stored OAuth state with mcpdo**

Each MCP Inspector surface has its own way to get rid of saved OAuth state: the web client has **Clear OAuth** controls, the TUI clears from its **Auth** tab, and the CLI's `--relogin` flag revokes and discards stored auth before starting over. When working with `mcpdo`, the subcommand that clears stored state is `auth/clear`.

```bash
mcpdo auth/clear
```